Why can't you switch off protection and replace an Anthropic resource in one Terraform run? The Anthropic Terraform provider requires the protection change to be applied separately, before anything else. The order for a replacement is an apply that only turns protection off, then the replacement itself, then a final apply that turns protection on again. A destroy follows the first two steps. The argument you flip, first to `false` and later back to `true`, is `deletion_protection`.